**`setMcpServers()` and names shared with `.mcp.json`**

`setMcpServers()` in the TypeScript Agent SDK can be given a stdio, HTTP or SSE server whose name matches a server from an MCP installation scope, such as `.mcp.json`. Under that name, the session uses the tools of the server the app passed and not those of the installation-scope server. Before Claude Code v2.1.305, this could be undone: when the app reloaded plugins, Claude Code could disconnect the passed server and connect the installation-scope one.